The tres-asset-balance-validation skill, included in the TRES Finance plugin for Claude Code, validates EVM wallet balances held in TRES Finance by requesting each wallet's data from the DeBank API. Its rate-limiting instruction is to add a 0.3s delay between wallet requests. The stated reason for the pause is to avoid 429 errors, the rate-limit response, while working through the wallets.